Another chat or project that still uses a file gives it no protection against a direct delete by ID. A report that Claude gave a user in one claude.ai chat and that a second chat also uses is removed all the same. The request works whether the original chat still exists or has been deleted, and a 404 comes back if the file is already deleted. This is how Delete file in the Compliance API treats the `claude_file_` IDs that a Claude Enterprise organization collected from the chat.